**Does every Anthropic telemetry destination have to name its workspaces one by one? I thought an allowlist was the only option.**

An allowlist is one of three forms. In the Anthropic Terraform provider's `anthropic_beta_telemetry_destinations` data source, `items.workspaces` describes which of the organization's workspaces a destination covers. It has three read-only nested attributes: `all`, `exclude` and `include`.

A destination covers a workspace when its `workspaces.type` is `all`, when its `include` list has the workspace, or when its `exclude` list doesn't have it. The data source's optional `workspace_ids` argument uses that rule to return only the destinations that cover at least one of the workspaces (`wrkspc_...`) you list.